Early removal of the first install follows a fixed sequence in a Claude Enterprise MCP tunnel certificate option change. Remove any added hosts of the first install, then remove the install itself with its own name and directory, all before setting up the second install. The hosts return later. After the second install passes the setup page's tool call test, add them back and use the second install as their first host.